Anthropic-schema client tools are Claude API tools whose schema Anthropic publishes while the application handles execution. They are the approach for standard dev operations: bash, file editing, and desktop and browser control, served by `bash`, `text_editor`, `computer` and `browser`. The reason to choose them is reliable calling, which comes from the schema being trained-in. The application still runs each operation and returns a `tool_result` block.